**Many workers, one code repository**

A developer is building a tool that updates old code comments across a large repository using many agents. He assumes that he must create a conversation for each worker, write each prompt, and copy the files to every one of them.

A workflow run in Claude Managed Agents (beta) covers those steps. A workflow is a program that an agent writes to run many agents, and a run is one execution of it. Each agent in the run works in its own session thread, and the server creates those threads as the workflow needs them. The prompt for each agent is written by the workflow program. Copying is unnecessary as well, because a run's agents work with the same files in the session's sandbox. He places the repository there and describes the update he wants.